**Q: The video I pull out of a Zoom meeting with the Windows Meeting SDK looks scrambled, and I keep second-guessing the pixel format. Is there a way to check it with an outside tool?**

Save the raw YUV data and play it with ffplay. The Zoom plugin's raw video capture guide, in Anthropic's knowledge-work-plugins repository, suggests this test to verify the format when frames look corrupted. The SDK provides raw video as YUV420 (I420), not RGB. The guide pairs the ffplay test with a checklist: a buffer of `width * height * 1.5` bytes, planes in the order Y, U, V, quarter-size U and V planes, and correct handling of rotation.